The PaidSync connector, bundled with the Google Search Console by PaidSync.ai plugin in the Claude marketplace, does more than give the plugin live access for its Search Console skills: it also manages ad accounts. The plugin's listing says that any change the connector makes is shown to the user first and is carried out only after the user approves it.